`extract_form_field_info.py` is a script in the pdf skill of the research-agent demo in anthropics/claude-agent-sdk-demos. Given a PDF with fillable fields, it creates a JSON file listing those fields:

```
python scripts/extract_form_field_info.py <input.pdf> <field_info.json>
```

According to the skill's FORMS.md, a basic entry in the list has four properties: `field_id`, a unique ID for the field; `page`, the page number counted from 1; `rect`, the field's bounding box; and `type`, which is "text", "checkbox", "radio_group" or "choice".